**Set `selectionBg` in my Claude Code theme. No effect. Why?**

The first thing to check is the renderer, because Claude Code uses `selectionBg` only in fullscreen rendering mode, where it colors the background of text you select with the mouse. Two other custom theme tokens have the same restriction. `userMessageBackgroundHover` sets the background behind a message while it is hovered or expanded, and `composerSidebarBackground` sets the background of the panel next to the conversation, such as the diff panel or a mod's pane.

To switch renderers and save the preference, run `/tui fullscreen`. In screen reader mode, that command prints an explanation instead of switching, except in attached background sessions. If you are already in fullscreen, check the color value, since invalid values are ignored.